An app designer ran "Check" on the "Check whether this design system can move to Claude" card in standalone Claude Design (claude.ai/design) and got files grouped under several complaints. He assumes he must delete them all.

Many can be repaired instead. A design system becomes an artifact in Claude, and each message has its own fix:

- Too large for an artifact: shrink or remove the files.
- With a name an artifact can't use: rename them.
- A kind an artifact can't hold: convert or remove them.
- Can't go in a design system artifact: remove them.
- Can't be opened: save them again, or remove them.
- With characters that can't be read: fix or remove them.
- Contents missing: remove them.

He then clicks "Check again" until it says "Nothing found in the way," and moves the design system like a project.